Cutting spend below Claude Opus 4.8's $5 / $25 per million tokens (input / output) does not require giving up its 1M-token context or 128K max output. Two lower-priced current models keep both limits, and each has `medium` as the effort parameter's default on the Claude API. The one at $2 / $10, with adaptive thinking always on, is Claude Sonnet 5.6. The one priced from $0.10 / $0.50, with thinking listed simply as "Adaptive", is Claude Haiku 5.5.